Fatima, an Owner at a media company on a seat-based Claude Enterprise plan with usage credits enabled, downloads the spending CSV from Analytics. Two things look wrong to her. This morning's heavy work is absent, and the totals seem small for such a busy team.

Both results are expected from the exported spend report in Claude usage analytics. Spend data on Team and Enterprise plans refreshes daily and has a one-day delay, so today's activity is not in the file yet. What the export covers also depends on the Enterprise plan type. On usage-based Enterprise plans, it captures the organization's full usage. On seat-based Enterprise plans with usage credits enabled, it reflects only spend that exceeds the seat allotment. Fatima's file is therefore a record of overage, and she should not present it as everything her team did in Claude.